A freelance developer has been asked by a small property agency to cut down the back-and-forth around lease paperwork. The agency's staff spend their days handling files and chasing signatures, and the developer wants to know whether the Claude marketplace lists anything built for that kind of work.

Lumin is one such entry. It is an extension listed among the plugins in the Claude marketplace, and its tagline reads "Smarter Workflows for Files and Signatures." According to its listing, the extension empowers developers to build smarter, more automated document workflows, which matches the developer's task of automating how the agency's documents move. The listing is at claude.com/marketplace/plugins/lumin-82219f, and it carries an "Add to Claude" link that opens in a new tab.